"Look for repeated code" gives an agent better direction than an exhaustive list of variable naming rules, according to Zach Lloyd. An agent that is given principles, along with the reasons behind them, can reason and generalize rather than follow rigid instructions. Lloyd's phrase for this is to write a skill file "as though you're instructing a smart person, not like you're programming a computer." Both points are tips from the team at Warp, which he founded, for writing self-improving skills.